A payments company's security team has been approved for Anthropic's Cyber Verification Program, one of the programs that give approved organizations more access. The analysts call Claude from an AWS account, though, and nothing about those calls tells Anthropic that the account belongs to the approved company.

A linked cloud account on Claude Platform closes that gap. The term means an AWS account, Google Cloud project, or Azure subscription that an organization has proved it administers. Once the proof is in place, the organization's Anthropic programs can apply where it uses Claude. For this team, the move is to link the analysts' AWS account to the company's Anthropic organization through the Verification Portal, the place where organizations request Anthropic's programs. An AWS account link covers Amazon Bedrock and Claude Platform on AWS.